A user may request brand guidelines without supplying any material to build them from. For that case Claude has instructions to look for a discovery report left by an earlier `/brand-voice:discover-brand` run and to consult `.claude/brand-voice.local.md`, where known brand material locations may be recorded. Claude is also to suggest running discovery first with that same slash command. This fallback is written into the guideline-generation skill of Tribe AI's Brand Voice plugin for Claude Cowork.